**Windows user. I have a permission rule and a hook that point at my temp folder using its short path. Do I need to touch them after updating Claude Code?**

You should. On Windows machines where `%TEMP%` has a short (8.3) name, Claude Code 2.1.339 (December 7, 2026) changed its temp paths to use the long names. Any hook or permission rule that names the short path should name the long one too. The advice is to add the long form alongside the short one, so keep your existing entry and write a second for the long path. This change applied only to Windows, and only where `%TEMP%` has a short name, so machines without one fall outside it.